**For the craft part of a grades 6–8 ELA plan from `k12-lesson-plan-creation`, students just need to spot and name the technique, correct?**

Spotting it is not enough. In the grades 6–8 English language arts arc of Anthropic's `k12-lesson-plan-creation` skill, the Vocabulary & Craft phase covers 1–2 Tier 2 vocabulary words plus one craft focus, and students analyze the effect of that craft rather than just identify it. The Writing Task that follows is built on claim + evidence + reasoning. That structure is modeled for students in grades 6–7, and a counterclaim is expected by grade 8.